**Q: I switched to `thinking: {type: "between_tools"}` as advised and I'm still getting 400s. What are the restrictions?**

`between_tools` is the thinking-off setting for Claude Sonnet 5.5, and several situations make it fail:

- Effort is `xhigh` or `max`. The error reads `output_config.effort 'xhigh' is not supported when thinking is disabled on this model. Use effort 'high' or below, or enable thinking.`
- `display`, `budget_tokens` or `block_binding` is sent alongside it.
- Effort changes on a per-message basis, giving an error like `messages.N: output_config.effort 'low' differs from the 'high' in effect before it; ...`
- The model isn't Claude Sonnet 5.5. Every other model replies `"thinking.type.between_tools" is not supported for this model.`

Match your Claude API request against that list, starting with the model ID.